**Questions and answers: doubled, skipped and late plugin events**

The Claude Compliance API feed at `GET /v1/compliance/activities` does not map one event to every plugin fetch or state change.

*When is `claude_plugin_downloaded` written?* Two situations trigger it, and the optional `reason` field tells them apart. An explicit install, update or download by the member gives `user_action`. A fetch that creates the member's install record for the plugin gives `first_delivery`. A third value, `unspecified`, also exists.

*What counts as a first delivery?* Either a background sync of a plugin distributed to the member, or the member's own first install. The second case is also an explicit action, so it carries both records, and counting activities would count that install twice.

*Which fetches are skipped?* Re-syncs are not recorded, and neither are fetches that only show a plugin's files in the browser. If the member enabled the plugin in Claude, the feed already holds `claude_plugin_enabled`, and a client's later background sync of that plugin adds nothing.

*Does the feed show the moment a security scan allowance ends?* Not reliably. An allowance is an administrator's decision to permit a plugin version despite its scan verdict, tracked by `claude_plugin_security_scan_override_updated`. A `revocation_reason` of `admin` means an administrator revoked it. The value `superseded` means the system did so, because a newer completed scan replaced the allowed one or the allowed scan was no longer on record. That system revocation is recorded only the next time an administrator allows or revokes on the same version, so it may arrive long after the allowance lapsed, or never. The absence of a revocation event therefore does not show that an allowance still applies.

*Why does an allow event have a `revocation_reason`?* When the allowance is recorded, the field carries `unspecified`.